An option, RSU or restricted stock grant counts as a routine board action when it goes to existing plan participants. A contract approval counts when the contract is below a material threshold, and an intercompany loan or services agreement when its terms are at arm's length. Appointing or removing officers, authorizing bank accounts or updating signatories, passing annual authorizations for matters like tax and benefits plans, and changing the registered agent or office complete the list. Anthropic's claude-for-legal written-consent skill groups these under "Routine — direct precedent likely".